**Where do camera control and remote control requests show up in the Zoom Video SDK for Windows, and how does the app see whether a camera request was approved?**

They show up on `IZoomVideoSDKDelegate`, the SDK's callback interface. The Windows API reference in the partner-built Zoom plugin of Anthropic's knowledge-work-plugins repository lists two camera control callbacks: `onCameraControlRequestReceived`, which supplies an `IZoomVideoSDKCameraControlRequestHandler*`, and `onCameraControlRequestResult`, whose `bool isApproved` gives the outcome. Remote control has three: `onRemoteControlStatus`, `onRemoteControlRequestReceived` with an `IZoomVideoSDKRemoteControlRequestHandler*`, and `onRemoteControlServiceInstallResult(bool bSuccess)`.

```cpp
virtual void onCameraControlRequestResult(IZoomVideoSDKUser* pUser, bool isApproved) = 0;
virtual void onCameraControlRequestReceived(IZoomVideoSDKUser* pUser,
                                           ZoomVideoSDKCameraControlRequestType requestType,
                                           IZoomVideoSDKCameraControlRequestHandler* handler) = 0;
virtual void onRemoteControlRequestReceived(IZoomVideoSDKUser* pUser,
                                           IZoomVideoSDKShareAction* pShareAction,
                                           IZoomVideoSDKRemoteControlRequestHandler* handler) = 0;
virtual void onRemoteControlServiceInstallResult(bool bSuccess) = 0;
```